**User-defined labels on an Anthropic Workspace**

Users can define their own labels for an Anthropic Workspace as pairs of a string key and a string value, with the restriction that no key may start with `anthropic`. A Terraform configuration reads these pairs as a Map of String. In the Anthropic Terraform provider, that map is the `tags` attribute of the `anthropic_workspace` data source, where it is read-only.